Before registering a Microsoft Entra tenant for Claude API Workload Identity Federation, decode a sample token and read two claims. The `ver` claim tells you the token version, `1.0` or `2.0`. The `iss` claim names the issuer, which for v2.0 tokens is `https://login.microsoftonline.com/<TENANT_ID>/v2.0`. Anthropic requires an exact match between that `iss` string and the registered value, and any difference is an issuer mismatch. The setting that has to hold the string is `issuer_url` on the Anthropic federation issuer.